**"Upgrading from research preview": who needs to read it first**

"Upgrading from research preview" is the guidance for anyone who already has a research preview MCP tunnel in claude.ai. It should be read before deploying a change to that tunnel with the Claude Enterprise apply-a-change steps. Three signs on the tunnel's page identify a research preview tunnel, and any one of them is enough: a **Beta** badge, a **Beta token**, or the absence of a **Connect tokens** section.